**I want the newest model guarding my auto mode sessions, so I put Claude Opus 5 in `CLAUDE_CODE_AUTO_MODE_MODEL`. Good idea?**

That setting won't take effect. Claude Code doesn't accept Claude Opus 5 or later, or Sonnet 5.5 or later, as the auto mode classifier, the model that reviews actions in place of permission prompts. With one of those in the variable, the default classifier model checks your actions, and that default is usually Claude Sonnet 5.

To get a classifier of your own choosing, set a different model by its full ID, for example `claude-sonnet-4-6` for Claude Sonnet 4.6. The variable requires Claude Code v2.1.302 or later.